Priya manages a small catering company and has written a new routine for Claude to use in Cowork. Her summary line lists its options in square brackets separated by vertical bars, and her email template marks the client's name as a bold word in square brackets. A colleague tells her both may stop it from working.

The colleague is right, according to the skill authoring reference in Anthropic's Small Business plugin, which names two patterns that break Cowork's YAML parser. The first is a skill description containing both square brackets and pipes; the fix is to write the usage in prose. The second is a bold-wrapped placeholder, meaning double asterisks around a square-bracketed word, especially inside a fenced code block. The fix there is plain angle brackets, as in `<name>`. Priya rewrites her options as a sentence and changes each placeholder to angle brackets.